**How can I tell whether my Claude Code mod's toast call even fired? Nothing pops up in my interactive terminal session.**

Check the debug log, which you get by starting the session with `claude --debug`. A `$.ui.toast` call that ran leaves a line containing your mod's name and the toast's text:

```text
$.ui.toast (first-mod): build finished
```

If no such line exists, search for one explaining why Claude Code refused the call:

```text
first-mod: $.ui.toast dropped: timeoutMs is a whole number of ms, 1 to 60000
```

That example says `timeoutMs` must be a whole number of milliseconds between 1 and 60000. When the first line is present, the call went through and the cause lies elsewhere, such as a pane holding toasts.